**Where do I pick which release track Claude Code follows?**

Look in `/config`. Version 2.1.3 of Claude Code, dated January 9, 2026, added a release channel toggle to that slash command. The term for the track is "release channel", and the toggle offered two values: `stable` and `latest`. To see the channel afterward, use `/doctor`: Claude Code 2.1.6 (January 13, 2026) gave it an Updates section showing the auto-update channel and the available npm versions (stable/latest). If you can't find the toggle in `/config`, run `claude --version` to see whether your installation predates 2.1.3.